An IT reviewer is assessing Claude for Government for his agency. His checklist asks for a detailed threat model, an independent audit report and evidence of penetration testing, and he has been searching public product pages for each one without finding a download.

These assurance materials are requested through the Anthropic Trust Center at https://trust.anthropic.com. The materials available by request include the security architecture overview, the SOC 2 Type 2 report and the penetration testing summary. The security architecture overview is the one to ask for when the question concerns the sandbox that Claude Desktop uses to run code, because it contains the detailed threat model and isolation design. The reviewer goes to the Trust Center, requests access, and matches the three documents to the three lines on his checklist.